Two Claude organizations sit under one university: the main campus has Claude Enterprise, and an affiliated institute is on a HIPAA-ready Enterprise plan. A platform engineer has been asked to budget one project that vets staff attachments on claude.ai for both.

The relevant feature is file checks, in which Anthropic sends details of an uploaded file to the organization's AI security server for an allow or deny verdict. Availability decides the scope of the project. File checks are a beta for Claude Enterprise organizations, and being on Enterprise isn't enough on its own, because some organizations are excluded. A HIPAA-ready Enterprise plan is one example of an excluded case.

So the engineer leaves the institute out of the plan. For the main campus, he confirms that the organization can use file checks before committing development time, and he records that the feature is in beta.